**What's the minimal code to get a self-hosted worker running? I tried thinking of `tools` as a fixed list and got confused about where the session context comes from.**

In the Anthropic TypeScript SDK, `tools` here is a factory: a function that the worker calls with the context of each managed-agents session. Build the worker from the beta namespace, then call `.run()`:

```ts
import Anthropic from '@anthropic-ai/sdk';
import { betaAgentToolset20260401 } from '@anthropic-ai/sdk/tools/agent-toolset/node';

const client = new Anthropic();

await client.beta.environments.work
  .worker({
    environmentId: process.env.ANTHROPIC_ENVIRONMENT_ID!,
    environmentKey: process.env.ANTHROPIC_ENVIRONMENT_KEY!,
    workdir: '/workspace',
    tools: (ctx) => [...betaAgentToolset20260401(ctx), myCustomTool],
  })
  .run(AbortSignal.timeout(60 * 60_000));
```

`myCustomTool` stands for any `BetaRunnableTool` of your own, and the abort signal times out after one hour. The standard toolset is Node-only and executes shell and file operations directly on the host, so run this process inside a container or other isolation boundary you control.